# Code review: a Python agent in `bypassPermissions` mode

The submitted change uses the Claude Agent SDK for Python:

```python
options=ClaudeAgentOptions(
    permission_mode="bypassPermissions",
)
```

The author notes that a short `allowed_tools` list will be added later to limit the agent, and that no `canUseTool` callback is needed.

**Comment 1: `allowed_tools` won't limit this agent.** In `bypassPermissions`, calls to unlisted tools are approved too. Everything is auto-approved except the actions that no mode auto-approves, and Claude has full system access. Use the mode only in a controlled environment where you trust all possible operations.

**Comment 2: Use the controls that still work.** Hooks, deny rules, and `ask` rules that apply are evaluated ahead of the permission mode step and can still block a tool. The cross-session messaging safeguards also remain in force.

**Comment 3: Some calls still go to the callback.** `canUseTool` handles calls that need approval, and these fall through to it even in this mode:

- Connector tools your organization set to `ask`
- Tools that require user interaction
- Recognized critical-path removals, such as `rm -rf ~`
- Bash commands flagged `Dangerous rm operation not ruled out`
- Outside a cloud session, custom tools your application marks `always_ask`

**Comment 4: The removal check has gaps.** It can miss some commands, and the critical-path removal prompt can be turned off. Under the sandbox's auto-allow mode, some critical-path removals in inline scripts run without the callback seeing them.

**Comment 5: Check the runtime user.** If this runs on Linux or macOS, start it as a non-root user to avoid a startup failure.